**Two version-dependent inputs to a custom clone script**

In a Claude Code self-hosted environment (public beta, Team and Enterprise plans), the `checkout` hook replaces the runner's clone and fetch, and some of its inputs depend on version. Starting with v2.1.280, the runner fixes git settings for any git the hook invokes, using `GIT_CONFIG_COUNT`, `GIT_CONFIG_KEY_n`, and `GIT_CONFIG_VALUE_n`. Starting with v2.1.229, the hook can learn where a session originated, with values like `ios`, `desktop_app`, or `web_claude_ai`. That variable can be unset, so a script using `set -u` references it as `"${CLAUDE_RUNNER_CLIENT_PLATFORM:-}"`.